**Troubleshooting: a Claude API agent stops partway through a long task**

**Symptom.** A research agent built on the Claude API reads several large files, records a few notes, and then its next request is rejected. The task ends unfinished.

**Check the window size.** The context window is the number of tokens a model can take in on one request. Earlier Claude models cap it at 200K tokens. Once the accumulated conversation exceeds that limit, the API rejects the next request, and an agent with no context management has no way to continue.

**How early it can happen.** The Claude Cookbook's context engineering notebook (published March 20, 2026) replayed an unmanaged research-agent run against a 200K limit. The agent got through just 3 turns. Its last successful request held 168,242 tokens, and by then it had attempted 8 file reads and taken 2 notes.

**Root cause.** In that run the window filled with hundreds of thousands of tokens of file content, most of which the agent had already processed and noted. Moving to a model with a 1M-token window leaves that cause in place. The request goes through, but the same pile produces context rot, a decline in recall as the window fills. The two failures differ only in how they surface.

**Fix.** One remedy is compaction, which replaces a long conversation with a summary of it. Anthropic's first-party API offers a robust, tested version with three properties:

- It triggers automatically at a token threshold.
- It uses a typed content block that slots natively into the conversation.
- It handles tool-use pairing correctly.

Because the bloat in this case is file content returned by tools, tool-result clearing is also relevant. It drops old, re-fetchable results while keeping the record that each call happened.